**Reference table: who is responsible for what on each Claude build path**

An agent built with Claude depends on an agent loop (the cycle that advances the agent through its task), on tool execution (running the tools the agent uses), and on somewhere to run. The table assigns these responsibilities for Claude Platform's three build paths. Its columns run from the most developer control on the left to the most work offloaded to Anthropic on the right.

| | Messages API | Claude Agent SDK | Claude Managed Agents |
|---|---|---|---|
| Position | Most control | In between | Most offloaded |
| Agent loop | You write it | The SDK provides it | Anthropic hosts it |
| Tool execution | You run your own tools | The SDK provides it | Anthropic hosts it |
| Where it runs | Your own infrastructure | A process you operate | A runtime Anthropic hosts |

**Reading across the rows.** In the agent loop row, the first step to the right removes the writing, and the second step moves the loop onto Anthropic's hosting. The tool execution row follows the same pattern: your own tools on the Messages API, execution supplied in your process with the Agent SDK, and hosted execution with Managed Agents.

**Reading down the last column.** Only Claude Managed Agents has Anthropic's name in all three responsibility rows. A developer who wants the runtime hosted along with the loop and tool execution should therefore choose Managed Agents, which hands Anthropic a larger share of the implementation than either of the other paths.